**Q: I'm about to bring an existing Claude Tag Slack channel under Terraform, and I have no idea what was configured on it earlier. How do I find out before I change anything?**

Import the channel as an `anthropic_beta_claude_tag_slack_channel` resource and run a plan. That is how the Anthropic Terraform provider lets you see what the channel stores before the resource takes it over. For each stored setting that you want to keep, add it to the resource's `settings` argument.

This step matters because skipping it can lose data. The first apply on a channel that is already set up clears any stored `enabled`, `instructions`, `model`, `environment_id` and `guest_policy` missing from `settings`. Without the import, the plan does not list them, and the old values cannot be restored afterward.